A fallback credit token comes back in a refusal's `stop_details` on the Claude Messages API and discounts a retry on another model. The feature is in beta under `fallback-credit-2026-07-01`. When the retry passes the token as a plain string in `fallback_credit_token` and the token fails, the default result is a 400 error, with no answer from the fallback model. Code that keeps this default has to catch the error and recover on its own; the alternative is the `best_effort` mode, which serves the answer at the normal price.